**Separating the reply from the run summary**

Both the agent's answer and the wrap-up of its run arrive under the same `event: message` label, so the event name alone cannot distinguish them. This holds for the Python Claude Agent SDK server in "Hosting your agent", a Claude Cookbook notebook dated May 22, 2026. The distinction sits inside the JSON: a reply is tagged `AssistantMessage`, while the summary that directly precedes `event: done` is tagged `ResultMessage`. The key that carries these tags is `type`.